**Q: The analyzer suggested adding "think step by step" and "be careful" to my Claude app's prompt as part of a bigger fix. Harmless, right? I figured I'd clean that stuff up at the end.**

Take them out now. When hill-climbing a Claude-powered app on a fixed eval, each proposed change gets a de-fluff pass before it is applied, and those two phrases are exactly what the pass removes: advice with no operational content. It also cuts platitudes and sentences that merely restate default behavior.

Saving the cleanup for the last round is the wrong schedule. Fluff builds up one reasonable-sounding sentence at a time, so the pass belongs in every round, on that round's proposal, before the edit touches your files.